An observability engineer named Hana is debugging a failed agent run. In her monitoring tool, the captured request body stops partway through, just before the part she wants to read. Her company uses a third-party deployment of Claude Desktop.

The setting that fits is `otlpAttrMaxChars`, which Claude Desktop v2.31226.0 (2026-10-08) added for third-party deployments. It set the length at which Cowork tasks and Code sessions cut captured content, such as a raw API body, in the OpenTelemetry export, the telemetry that the app sends to a collector.

With the key unset, the cut came at 61,440 characters, which explains the truncated body. The key accepted values from 256 to 15,000,000 characters. Hana can ask her administrator to set a value above 61,440 to keep longer bodies, and a team that wants shorter records can set a lower one, down to 256.